**Optional headers of Test a Telemetry Destination**

Test a Telemetry Destination, the Claude API's beta endpoint at `POST /v1/organizations/telemetry_destinations/{destination_id}/test`, accepts two optional headers. `anthropic-version` is a string. `anthropic-beta` is an array of AnthropicBeta values. A curl request can set the first one as follows:

```bash
-H 'anthropic-version: 2026-10-21'
```